# The GitHub integration in Claude

Questions about software are easier to answer when the code itself is in view. Claude's GitHub integration links GitHub repositories directly to Claude, giving it comprehensive context on a codebase so that it can better understand and assist with development tasks. Repositories are chosen from a list, and there are two places to add them: a chat or a project.

Authentication comes first. Anyone who is not currently authenticated with GitHub is redirected to GitHub to authenticate, and the integration can be used only after that step.

**In a chat**, the entry point is the "+" button in the lower left corner of the chat interface. Its drop-down contains "Add from GitHub", which leads to a file browser for selecting specific files and folders. Claude accesses and processes the selected content when the message is sent and uses it to inform its response.

**In a project**, the "+" button sits in the upper right corner of the project knowledge section, and the drop-down entry is labeled "GitHub". From there, a user either searches the repositories they can access or pastes a repository URL, then selects files and folders in the file browser. The selection becomes part of the project knowledge, where Claude can access and process it.

| | Chat | Project |
|---|---|---|
| Position of "+" | Lower left corner of the chat interface | Upper right corner of the project knowledge section |
| Drop-down entry | "Add from GitHub" | "GitHub" |
| Result | Processed when the message is sent | Added to project knowledge |